IP allowlisting for an Inference hooks integration (Claude Enterprise only) means accepting traffic to your AI security server, the service that returns verdicts to Anthropic, from `160.79.104.0/21` and `153.61.216.0/21`. Both are part of the outbound IP ranges that Anthropic publishes. The inbound ranges listed alongside them don't cover all of these addresses, so don't use those. An allowlist narrows the server's exposure and nothing more: Anthropic egress traffic unrelated to Inference hooks uses the same blocks, so keep verifying the signature on requests.